Every morning, a bakery chain's operations lead, Hana, types the day's delivery times into Zoom Team Chat by hand. Her nephew, who codes, offers to automate the post and to pull up what she has already written.

He needs one path and two methods. In the Zoom Team Chat API, a user's messages live at `/chat/users/{userId}/messages`, relative to `https://api.zoom.us/v2`.

```
POST /chat/users/{userId}/messages   sendaChatMessage
GET  /chat/users/{userId}/messages   getChatMessages
```

POST sends a chat message, and GET lists that user's chat messages. The sending operation's ID is spelled `sendaChatMessage`, with a lowercase "a" after "send". Both appear under the Chat Messages tag in `team-chat.md`, the endpoint inventory that the Zoom plugin for Claude generates from Zoom's official API Hub OpenAPI document. That file advises checking the API Hub operation page for exact scopes before implementation.